**Am I right that `terraform init` fetches the Anthropic provider for me, as long as my configuration points at it?**

Yes. Running `terraform init` installs the Anthropic Terraform provider from the Terraform Registry for any configuration that uses `source = "anthropics/anthropic"`. That line belongs in the `required_providers` block, as in the getting-started example from the provider's README:

```hcl
terraform {
  required_providers {
    anthropic = {
      source  = "anthropics/anthropic"
      version = "~> 0.5.1"
    }
  }
}
```

Check the address carefully before you run the command. `anthropics/anthropic` is the only official source address, and a provider installed from any other address could read your Anthropic credentials.